# Decision guide: diagnosing a failed Sentry triage run on Claude Managed Agents

This guide covers the Sentry triage quickstart in `managed-agents/sentry` of anthropics/claude-quickstarts and follows what its CLAUDE.md tells Claude to do.

**Gather the evidence.** Three things show whether the setup worked: the `credential: validation status` line from setup, any `session.error` from the run, and the downloaded report.

**Is one of these three signs present?**

- Validation says `invalid`.
- The first run fails with `mcp_authentication_failed_error`.
- The first run fails with 403s inside tool results.

**If so,** the Sentry organization is rejecting the user-bound MCP OAuth token, because of SSO (single sign-on) enforcement or a similar policy. The limitation is not specific to any one organization. An org-issued token would work, but it has to be sent as `Authorization: Sentry-Bearer`, and the vault, which stores the agent's credential, can send only `Bearer`. Claude is told not to loop on re-authorizing. It should instead show the user the "Known limitations" part of the quickstart's README and the `sentry-cli` alternative mentioned there.

**If not,** the quickstart's `skill.md` is the file to consult. It holds a debugging table and these gotchas:

- the vault always sends `Authorization: Bearer`
- `allow_mcp_servers` versus `allowed_hosts`
- archive-to-reauthorize
- a deployment pins an agent version
- DST (daylight saving time) cron semantics
- auto-pause

The first item on that list is the same constraint that rules out the org-issued token in the SSO case.